Over 75,000 lines of code, or dozens of research papers, in one request: these were the two yardsticks Anthropic used on August 12, 2025 to show how much 1 million tokens of context can hold. The first figure referred to a whole codebase submitted at once. Both described the long context window that Anthropic had just announced for Claude Sonnet 4 on the Anthropic API.